Where should an agent's tool calls physically run? With Claude Managed Agents self-hosted sandboxes, currently in beta, that choice is open, because the worker process that executes the calls can be built on whichever sandboxing platform you already use. When the answer is a Kubernetes cluster, Anthropic directs you to a ready-made piece rather than a from-scratch build: the Helm chart covered in its guide "Run sandboxes on Kubernetes".